**An agent loop written for the older computer tool needs rework**

Swapping one identifier isn't the whole job when a computer use agent leaves Claude Opus 4.8 or Claude Opus 5 for Claude Fable 5.2. Those two Opus models take the tool named `computer_20251124`. Send that same tool to `claude-fable-5-2` and the result is a 400 error, unless the request goes through Amazon Bedrock. Everywhere else, the agent loop has to be updated along with the declaration, because what Claude Fable 5.2 expects is a toolset: `computer_toolset_20260801`.